**Q: Which Lifesight connector tools handle measurement and reporting? Exact names, please.**

Of the 22 tools that the Lifesight connector gives Claude for working with a Lifesight marketing measurement workspace, these nine relate to measurement and reporting:

- `get_mmm_report`
- `list_mmm_models`
- `get_attribution_report`
- `compare_channel_measurements`
- `get_channel_saturation_curves`
- `get_geo_experiments`
- `get_creative_performance`
- `detect_spend_anomalies`
- `get_data_source_health`

The `mmm` in the first two names stands for Marketing Mix Modeling, one of the two methods that Lifesight combines, the other being Causal Attribution. Which insights are available depends on your models, experiments and connected data sources.